`/legal-clinic:build-guide` is a command in Anthropic's legal-clinic plugin for authoring a practice-area guide in 5-10 minutes. The guide tailors intake questions, per-document pedagogy overrides and review gates to the clinic. The cold-start interview offers it to the supervisor, but instructs Claude not to interrupt setup by running it inline: the profile is finished first, and the handoff comes after. Until a guide exists, the skills use the pedagogy default the supervisor picked and flag everything client-facing for the supervisor's review.